**Q: At what point can my Zoom Linux bot begin pulling raw meeting data, and what has to happen first?**

Wait until the `onMeetingStatusChanged` callback reports `MEETING_STATUS_INMEETING`. In the pattern from the Zoom plugin's Meeting SDK Linux guide (Anthropic's knowledge-work-plugins repository), the bot then gets the recording controller from the meeting service and starts raw recording, which is what enables raw data access. It calls `StartRawRecording()` only if `CanStartRawRecording()` returns `SDKERR_SUCCESS`:

```cpp
if (status == MEETING_STATUS_INMEETING) {
    auto* record_ctrl = meeting_service->GetMeetingRecordingController();
    if (record_ctrl->CanStartRawRecording() == SDKERR_SUCCESS) {
        record_ctrl->StartRawRecording();
    }
}
```

The guide's transcription bot subscribes to audio inside the same status check, right after this block.